An access-policy reviewer at a verified organization runs on Foundry and tidies earlier turns of each conversation before resending it. The team sized it using Claude Fable 5.1 figures and now asks whether `claude-mythos-5-1` needs fresh estimates or fresh testing.

The estimates carry over. Claude Mythos 5.1, offered only to verified organizations, is the same model as Claude Fable 5.1 in capabilities, limits, per-token pricing and API behavior, with one exception that matters here. Its history-editing check, which concerns edits to earlier turns, is enforced by default on the Claude API, Vertex and Foundry. The tidying step is what needs retesting.

For anything new, the team should pick `claude-mythos-5-2` where the organization has access, and `claude-fable-5-2` otherwise. Both of those enforce the check for every account.